The nightly reconciliation test at a crossword publisher keeps failing. A multiagent session in Claude Managed Agents builds each puzzle, with separate threads for the grid, the clues and the difficulty check. The test asserts that the three thread costs equal the session's cost, and the numbers never match.

The assertion is wrong, because the two quantities are not meant to be equal. There are two causes. First, the session figure additionally includes session running time. Second, each figure is rounded independently, so adding separately rounded thread values does not reproduce the session's rounded value.

The developer should drop the equality check and record the session-level `list_cost`, found on the session object's `usage` field or in the `session.usage` event. That session figure is authoritative. The per-thread `list_cost` on each thread's own `usage` still shows what the clue thread cost compared with the grid thread.